**Tracing a half-written file back to its cause on the Claude API**

Suppose an agent built on the Python or TypeScript Claude SDK saves a source file that ends mid-function, and the logs show no exception. Its `write_file` tool has `eager_input_streaming: true`, so on streamed requests the API forwards input fragments as they are generated and neither validates nor coerces the parameter. (One exception: on Claude Opus 5.6 and Claude Sonnet 5.6, a tool that also sets `strict: true` is still checked.) The accumulated `partial_json` can go wrong in two ways.

*Suspect one: the response stopped early.* Hitting `max_tokens` can end the input mid-parameter, and what remains usually parses as a valid partial object. The defense is to execute tools only when `stop_reason == "tool_use"`, since any other stop can leave a `tool_use` block incomplete. Each other value has its own response, and none involves running a tool:

- `max_tokens`: send the request again with a higher `max_tokens`.
- `model_context_window_exceeded`: shorten the conversation.
- `refusal` or `schema_enforcement_failed`: stop.
- `pause_turn`: continue the turn.

*Suspect two: the model emitted invalid JSON.* Both SDKs assemble the fragments with a tolerant partial-JSON parser. Given an unescaped inner quote, as in `{"contents": "say "hi" twice"}`, it ends the string early, and it drops trailing garbage. The caller often receives a silently truncated object where an error might have been expected.

That explains the clean logs. An exception handler cannot be the main safeguard, so the fix adds two gates before the write: check `stop_reason`, then validate the parsed input against the tool's schema.